`ant beta:worker run` is the entrypoint of every per-session container in the Cloudflare Containers demo of the anthropics/claude-quickstarts repository. The command belongs to the `ant` CLI and does three jobs inside the container. It serves the session's tools, which are `bash`, `read`, `write`, `edit`, `glob` and `grep`. It sends heartbeats for the lease on the work item that the Worker claimed. Finally, it exits 60 seconds after the session goes idle.